**Do I have to give up multi-model routing altogether to use preserved thinking on the Claude API?**

No, you have a choice to make per conversation. `model_binding_mismatch` appears when a conversation moves to a model that cannot read the thinking blocks produced earlier, as on a downgrade or fallback. The first option is pinning: keep the conversation on the model that produced those blocks, and the mismatch doesn't arise.

The second option is to continue routing and accept the cost, which is that turns served by the older model proceed without the newer model's reasoning. The unreadable blocks are dropped and the request isn't rejected. If you go that way, send each model the same `messages` (minus `role: "system"` messages for a model that rejects them) and leave the thinking blocks in.